Lena, a graduate student, starts a dozen Claude conversations a week about her thesis. She has put off linking her Google files because she expects to sign in again for every new chat.

The Google Drive connector is set up only once, from her connector settings in Claude. After that, Claude can use it in any conversation where she turns it on. To do so, she selects **+** at the lower left of the message box, finds **Google Drive** under **Connectors** or **Plugins**, and turns it on. Claude can then search her Drive and read files in that conversation.

The same connection also lets her choose files herself. Lena can pick a chapter draft to add to a single chat, or add it to a project's knowledge, where every chat in that project can use it. Drive files can be added only to a private project.